Claude Code picks the model for its built-in Auto mode safety check on its own unless an administrator of Claude Desktop on 3P names one. The choice matters only for a limited time: after Anthropic ends the built-in check, current app versions stop reviewing actions with that model. At that point, and once all users have updated, the administrator should delete the setting. It is the string key `autoModeClassifierModel`, supported from version 5.11492.0.